**Q: I've piled up a lot of skills in Claude Code. How do I tell which ones are dead weight?**

Run this at the Claude Code prompt:

```text
/skill-doctor
```

Claude Code 2.1.261, released September 4, 2026, added the `/skill-doctor` command for this job. It shows two things about the skills you have loaded: which of them go unused, and what they cost in context. Seeing both together lets you find skills that take up context without being used. The command was described as showing this information so that you can prune skills, which leaves the choice of what to remove with you.